The options of a browser toolset (`configs`, `urlPolicy`, `filePolicy`, `confirm` and `toolConfigs`) are passed when the driver is constructed. In the Anthropic TypeScript SDK's beta `browser_toolset_20260801`, changing any of them means building a new toolset and a new runner. `MyBrowser`, `backend` and `examplePolicy` below are your own driver, browser connection and URL policy.

```ts
const browser = new MyBrowser(backend, { urlPolicy: examplePolicy(['example.com']) });
const runner = new Anthropic().beta.messages.toolRunner({
  model: 'claude-sonnet-5-6',
  max_tokens: 1024,
  tools: [browser],
  messages: [{ role: 'user', content: 'Open example.com and tell me the page heading.' }],
});
```